**Custom skills do not suit one-off tasks**

A custom skill is a folder of instructions that Claude loads when a task matches the skill's description, and it pays off on work that Claude does repeatedly and that should come out the same way each time. It is not the right tool for a one-off task. When the job will happen only once, describe what you want to Claude in the conversation instead of building a skill for it.